**Q: My Claude Code cloud scheduled task failed with a 403. Aren't all 403s basically the same thing?**

They aren't, and the accompanying text tells you which one you have. In a Claude Code cloud session or cloud scheduled task, two forms lead to different troubleshooting paths.

A `403` carrying `x-deny-reason: host_not_allowed` is a network error.

A `403` with `Access restricted by network policy. Contact IT Administrator.` is a case of blocked Claude API calls, so follow the guidance for fixing those. If you are behind a self-hosted Agent Proxy, the relevant topic for this second message is Claude API errors for programs in a session.

Capture the header or message text along with the status code before you start diagnosing.